Agent Skills are modular capability packages for AI agents. As Anthropic's guide "Building effective AI agents" describes them, they provide a structured way to equip an agent with specialized knowledge, workflows and tool integrations that go beyond its base capabilities. The agent draws on a Skill when it needs one, so a team does not have to encode all of its domain expertise directly in prompts.